TextToQuant, a plugin in the Claude marketplace, works from a strategy described in words. The user states the asset, the timeframe, the entry and exit rules, and the stops and targets. TextToQuant then carries out three steps: it parses that description into exact rules, runs a backtest of those rules on real market data, and returns a graded report on the result.